**Conditional Access blocks device-code sign-in in our tenant, so I assumed Entra login for Foundry in Claude Desktop on 3P just can't work for us. True?**

No. Set the managed-configuration key `inferenceFoundryAuthFlow` to `browser`, so that Entra ID sign-in runs in the system browser instead of through a device code. Conditional Access policies that block device-code sign-in have no effect on this flow. It also works when **Allow public client flows** is disabled on the app registration, a setting that the device-code flow needs enabled. The browser flow does require one change in Entra: open the app registration and register this redirect address under **Mobile and desktop applications**:

```
http://127.0.0.1/callback
```